Sam is writing alert rules for a food delivery startup. When the Claude API stops sending traces to the company's collector, he wants a page to go out only if the system switched the export off. Deliberate shutoffs by teammates should stay quiet.

The field to branch on is the disabled reason of the telemetry destination, which is an OpenTelemetry destination registered for the organization. `TelemetryDestinationDisabledReason` says why a destination is disabled, and it has four possibilities. The reason is `caller` when a caller disabled the destination. When the Claude API disabled it automatically, the reason is `sustained_failure`, `invalid_address`, or `redirect`.

Sam's rule can therefore ignore `caller` and alert on the other three. Including the reason in the alert text tells the responder which kind of automatic disable occurred before they begin investigating.